The Stack Internal plugin in the Claude marketplace, made by Stack Exchange, Inc., includes two MCP (Model Context Protocol) connections, each with its own host. Stack Internal MCP EU connects to `mcp.eu.stackinternal.com`. Stack Internal MCP US connects to `mcp.stackinternal.com`. Both appear under the "What's included" heading of the plugin's listing.